# Troubleshooting: Claude Science Usage Numbers Look Wrong

These entries cover Claude Science figures in Analytics and in the Claude Enterprise Admin API (Enterprise plans only).

**Symptom: You can't find spend on the Claude Science tab of Analytics.**
That tab is for adoption and session metrics. For spend, open the Overview tab and choose Claude Science in the product filter. The same view compares active members across products.

**Symptom: Members use the Claude Science plugin in Claude, but Claude Science spend is lower than expected.**
Check two conditions. First, look at the dates, because plugin use before December 18, 2026 is recorded as Chat or Cowork spend. Second, check whether the organization has restrictions such as HIPAA or customer-managed encryption keys. In such organizations, plugin use goes to Chat or Cowork spend and not to Claude Science spend. Replies that don't use the plugin also land in Chat or Cowork spend.

**Symptom: Sessions are rising while messages stay flat.**
This is consistent with how the counts are scoped. Activity with the plugin in Claude contributes to active members, sessions and skills. The other counts, messages among them, cover only the standalone Claude Science desktop app, which has closed.

**Symptom: `distinct_session_count` is null in an API response.**
This field of the `science_metrics` object normally reports how many distinct Claude Science sessions there were. On aggregated rows where a distinct count can't be computed, it is null. Treat the value as unavailable; it doesn't mean that there were zero sessions.